A junior attorney has checked several extracted answers against the contracts and needs somewhere in the spreadsheet to record which ones held up. The workbook produced by the tabular-review skill, in Anthropic's corporate-legal plugin (repository anthropics/claude-for-legal), provides a place for this on its `Review` sheet.

Under the skill's Excel Output Spec, each data column is paired with a hidden `_source` column holding the quote and location, and a `Verified` column follows each such group. The `Verified` column is blank by default, and the reviewer is the one who fills it in. Its cells have dropdown validation offering three values: `✓`, `✗` and `?`. The attorney picks one of those three marks from the dropdown for each answer she has examined.